**Fewer interruptions, with a check still running**

Victor, a graduate student, sits clicking approval prompts while Claude Cowork gathers material for a literature review. "Automatically approve," or Auto mode, lets Claude keep working without asking about every step. Claude instead reviews each action for safety, looking for problems such as data exfiltration or prompt injection, and automatically blocks anything it determines to be unsafe. Connector tools set to "Always allow" skip that check, unless the connector marks the tool as destructive. When an action is blocked, Claude looks for a safer way to finish the task or pauses and asks Victor directly. If it keeps running into blocks, it switches back to asking permission for each step, which explains prompts reappearing mid-task. The check can miss risky actions. Victor selects Auto from the mode selector in the chat box.